**Creating a `ci-deploy-bot` identity from the shell with the Claude API**

To give a workload a named identity in a Claude API organization from the command line, start with an `org:admin`-scoped OAuth access token, which comes from `ant auth login --scope org:admin` or a workload identity federation rule. An Admin API key will not do. Put the token in the variable used as the bearer value, then send a JSON body with the name:

```bash
curl https://api.anthropic.com/v1/organizations/service_accounts \
    -H 'Content-Type: application/json' \
    -H 'anthropic-version: 2026-10-21' \
    -H "Authorization: Bearer $ANTHROPIC_API_KEY" \
    -d '{"name": "ci-deploy-bot"}'
```

The command calls the beta Create Service Account endpoint, `POST /v1/organizations/service_accounts`.